**Three pasted examples and a gut feeling**

Whenever a new Claude model appears, the maintainer of a language-learning app pastes in a few student sentences, skims the corrections, and decides by impression. Twice now, odd inputs have surfaced problems later.

A sounder way to decide whether to upgrade or change Claude models has four steps:

1. Create benchmark tests specific to the use case. Having a good evaluation set is the most important step in the process.
2. Test with the app's actual prompts and data.
3. Compare performance across models on accuracy of responses, response quality, and handling of edge cases.
4. Weigh performance and cost tradeoffs.

For this app, the evaluation set holds real student sentences, including the strange ones that mix two languages. Each candidate model runs the production prompt against that set, and any improvement is weighed against its cost.